Marta runs a small pottery studio and has no website. She keeps opening the site of a design shop in another city and wishing that her studio had something that looked like it, but she has never built a web page and cannot describe the look well enough to brief anyone.

Copy Any Design, a plugin by WeInc listed in the Claude marketplace, is made for this case. It turns a website that a user likes into the user's own live website in that design, carrying the user's name and words. Marta would add the plugin to Claude, share the link to the site she admires, and ask Claude to copy its design for her studio. WeInc then rebuilds the design for her business. According to WeInc's listing, a preview link comes back in the chat, and going live on a weinc.app address is free.